Anthropic's rule of thumb for Claude Code subagents rests on two thresholds. A task that requires exploring ten or more files, or that involves three or more independent pieces of work, is a strong signal to direct Claude toward subagents. A subagent is an isolated Claude instance that has its own context window and returns only its result. The tip appears in Anthropic's guide of April 7, 2026.